A hotel-booking backend written in C# fails to compile after its developer copies a line that lets the server evaluate each agent tool call. The class name does not exist in the SDK version pinned in the project.

The line sets the `auto` permission policy of Claude Managed Agents. Each typed SDK has a dedicated type for it, starting from a specific release:

```
C# 12.48.0+   PermissionPolicy = new BetaManagedAgentsAutoPolicy()
Go 1.72.0+    OfAuto: &anthropic.BetaManagedAgentsAutoPolicyParam{}
Java 2.63.0+  .permissionPolicy(BetaManagedAgentsAutoPolicy.builder().build())
PHP 0.48.0+   permissionPolicy: BetaManagedAgentsAutoPolicy::with()
```

In Go, `OfAuto` is the arm to set inside the `PermissionPolicy` union.

The C# project needs 12.48.0 or later. If the pinned version cannot move yet, the developer can build the request with cURL or `ant` instead, writing the policy in JSON as `"permission_policy": { "type": "auto" }`. The same two choices, upgrading or using cURL or `ant`, apply to older Go, Java and PHP releases.